**What web client load-test latencies include in the MCP Inspector**

Latency figures from a load test in the MCP Inspector web client contain two things besides the server's own time: the hop from browser to backend, and the page's recording of each call in the monitoring sidebar. For numbers that reflect the server rather than the page, shut the sidebar. Both additions exist because the run executes in the browser. The tab holds the inspected connection, including transport, OAuth tokens, headers and negotiated era, so the backend does not run the test.